An analyst at a cosmetics retailer saw an analysis tool mentioned for the back-office assistant and asks whether the hosted version offers it, and which of the platform's own tools are switched on. For the Managed Agents merchant agent in the anthropics/commerce-agents repository, the analysis tool is absent. `run_analysis` is not on the Managed Agents path: the manifest, `agent.yaml`, declares no such tool, and the system prompt, `system.md`, carries no analysis rule.

Of the built-in agent tools, only `read` is enabled, and the platform uses it to load skill bodies. The other tools the agent can call are the ones its manifest lists: 18 merchant tools from the `merchant` MCP server, such as `query_metrics`, and 4 presentation tools executed by the business's portal.